# How to Create a Memory Store on Amazon Bedrock with curl

This procedure creates a Managed Agents memory store, a named container for agent memories, through the Claude API beta on Amazon Bedrock.

**1. Set the environment variables.** The command reads `AWS_REGION`, `AWS_ACCESS_KEY_ID`, `AWS_SECRET_ACCESS_KEY` and `AWS_SESSION_TOKEN`. The Region appears twice: in the host `https://bedrock.$AWS_REGION.amazonaws.com` and in the SigV4 signing option.

**2. Decide on the body.** Only `name` is required. You may add `description`, `metadata` and `backend`, or skip all three.

**3. Send the request** to `POST /anthropic/v1/memory_stores`, letting curl sign it with AWS SigV4:

```bash
curl https://bedrock.$AWS_REGION.amazonaws.com/anthropic/v1/memory_stores \
    -H 'Content-Type: application/json' \
    -H 'anthropic-version: 2026-10-21' \
    -H 'anthropic-beta: managed-agents-2026-04-01' \
    --aws-sigv4 "aws:amz:$AWS_REGION:bedrock" \
    --user "$AWS_ACCESS_KEY_ID:$AWS_SECRET_ACCESS_KEY" \
    -H "x-amz-security-token: $AWS_SESSION_TOKEN" \
    -d '{
          "name": "User Preferences",
          "description": "Per-user preferences and project context."
        }'
```

The access key and secret key go in `--user`, and the session token travels in the `x-amz-security-token` header. The two Anthropic headers are both listed as optional for this endpoint: `anthropic-version` takes a string, and `anthropic-beta` takes an array of beta names. This command sends `2026-10-21` and `managed-agents-2026-04-01`.

**4. Save the `id`.** A 200 response contains the new store, and its `id` is unique. It begins with `memstore_` and looks like `memstore_01Wf3kQ8tZxB2mVr7HcJ4aNd`. To check that you captured the right field, test it against `^memstore_(local_)?[0-9A-Za-z]{24}$`: the prefix, an optional `local_`, then 24 letters or digits.